Wispr Flow's integration for Claude has six meeting tools among the 16 tools on its Claude marketplace listing. Three of the names begin with `get_`, two begin with `list_` and one begins with `search_`. The full set of meeting tools is:

```
get_meeting
get_meeting_by_calendar_id
get_upcoming_meeting
list_meeting_series
list_upcoming_meetings
search_meetings
```